`safeguard_results` is the response field that holds the model provider's verdicts, its decisions on Claude's actions, for Claude Desktop Auto mode checks on an LLM gateway. In a streaming response it is in the `delta` object of the `message_delta` event, and in a non-streaming response it is at the top level. The `id` of each `tool_use` content block arrives in `content_block_start` streaming events, or in the `content` array when the response isn't streamed. The gateway must leave both the field and the IDs unchanged.